**I inherited a chat backend that constructs its own conversation history, and I have no idea whether it modifies old turns. Is there a way to make the Claude API tell me before we adopt Claude Fable 5.2?**

Yes. Claude Fable 5.2 applies a prefix check, which fails when `system`, `tools` or earlier messages change mid-conversation and thinking blocks are then sent back. For code that builds the `messages` array itself, run a test session:

1. Send the beta header `anthropic-beta: thinking-binding-controls-2026-08-01`.
2. Set `thinking.block_binding.prefix_mismatch_behavior` to `"drop_block"`, so affected blocks are dropped rather than causing a 400 error.
3. Log `input_transformations`.
4. Fix every `prefix_binding_mismatch` entry.

If Claude Code, claude.ai, Claude Managed Agents or the Claude Agent SDK manages the history, nothing changes for you.